# Ask the platform desk: a Swift app with a PHP backend

**Question.** I maintain a Swift client and a PHP server, plus some shell scripts that call Claude with cURL. My editor supports Agent Skills but isn't Claude Code. Is the `claude-api` skill useful to me, and how do I get it?

**Answer.** It is. The skill gives Claude reference material for building on the Claude API, and each part of your stack is treated differently.

PHP is one of seven SDK languages with complete coverage, alongside Python, TypeScript, C#, Go, Java and Ruby. Each has the Messages API SDK, the tool runner (beta) and Claude Managed Agents (beta). Your cURL scripts are covered for the Messages API and for Managed Agents (beta), but there is no tool runner entry for cURL. Swift belongs with Rust and C++ among the unsupported languages, so for the client you get cURL/raw HTTP examples.

The skill normally works out the language from project files, for instance `requirements.txt` for Python, `tsconfig.json` for TypeScript or `go.mod` for Go, and loads documentation to match. If your code shares one project and so uses several languages, expect Claude to ask which applies.

To install from the `anthropics/skills` repository, which holds the skill's source, run:

```bash
npx skills add https://github.com/anthropics/skills --skill claude-api
```

Teammates who want it as a Claude Code plugin can ask Claude Code to install the claude-api plugin from the anthropics/skills plugin marketplace, or enter these in order:

```text
/plugin marketplace add anthropics/skills
/plugin install claude-api@anthropic-agent-skills
```